"How soon does Claude start writing?" asks the developer of a wedding-toast drafting app. The app calls the Claude API, shows a spinner and reveals the whole toast once it is complete.

The choice of latency metric follows how the user experiences the wait. Time to first output (TTFT) measures how long until the first text or tool call appears, after any thinking, and it is best when someone watches output stream. Time to last token (TTLT) measures how long until the full task is finished. Nobody using this app sees the opening words early, so first-output timing means little until the app streams, and TTLT describes the spinner.

If the developer still picks TTFT when `/claude-api latency-optimize` asks which metric matters most, the workflow uses that choice and says plainly what the figure can and can't show for an app that doesn't stream.